Sparse financials and no credit history are common among loan applicants at one community lender, where underwriters depend most on what conversation teaches them. To let such information feed its financial model, the lender uses Claude to extract an application's qualitative signals and quantify them. Judgment stays with the underwriters, whom the model augments and does not replace: "These are decisions about a person, not a credit score," said Chief Data Officer Sachi Shenoy, describing to Anthropic in June 2026 how Pacific Community Ventures works.